**Ten cases, all high quality. Why does a reviewer say my Claude app's eval is still too small?**

Quality doesn't fix the arithmetic. With ten inputs, each case is worth ten points of pass rate, so one flaky case, an input that passes on one run and fails on the next, swings the score by that much while nothing in your app has changed. You couldn't tell whether a prompt rewrite or a model migration helped. An eval with fewer than fifteen inputs is unreliable for this reason. Keep your ten as a seed and bring the set into the range of fifteen to a hundred, which is the recommended size for a first eval of a Claude-powered application.